A supervisor who assesses reserves from a system-generated aging report is performing a manual control that depends on that report being complete and accurate. The same dependence appears when management reviews a system-generated exception report, when a reconciliation draws on system-generated trial balance data, and when someone approves transactions that a system-generated workflow identified. Anthropic's audit-support skill for SOX 404 compliance, part of the finance plugin, calls controls of this kind IT-dependent manual controls.